A reminder for a stated time such as March 21, 2030 at 8AM takes one call, `set_reminder`. A question about the current time also takes one, `get_current_datetime`. Finding the weekday 11 days ahead takes two: Claude gets the current date and passes it on to `add_duration_to_datetime`. A gym reminder for next Wednesday takes those two calls followed by `set_reminder`. These chains of differing length come from the datetime agent example in the Claude Academy course on Claude with Google Cloud's Vertex AI, where Claude fits its tool calls to the request.